**Design note: the three channels from a browser driver to the model**

A driver for `browser_toolset_20260801`, the beta browser toolset in the Anthropic Python SDK, reaches the model through return values, errors and a state report. Each channel has its own rules.

*Return values.* The signature of each member tool in the base class fixes its return type. A string is text for the model, limited to a single line when the member is an action like a click. Reading members are different: whatever `get_page_text` returns is forwarded in full, so the length cap belongs in the driver. For `new_tab`, `switch_tab` and `list_tabs`, the model never sees the return value and relies on the `browser_state` block.

*Errors.* A `ToolError` or any other exception from a member becomes text the model reads unredacted, and the run goes on. Fixed phrases keep paths and URLs out of that text, `download_failed.error` included, and `str(exc)` is never acceptable. `ToolsetUsageError` is the exception that propagates and stops the run, since it signals a mistake in your code or options.

*State.* Every driver implements `_browser_state`, which the SDK invokes after each call whether it succeeded, failed or was refused:

```py
def _browser_state(self, context: BetaToolsetCallContext) -> BetaBrowserState:
    return BetaBrowserState(
        tabs=[{"tab_id": t.id, "title": t.title, "url": t.url, "active": t.active} for t in self.backend.tabs()],
        state_changes=self.backend.drain_changes(),
    )
```

`self.backend` is whatever reaches your browser. The changes cover opened tabs and downloads, expressed with the `BetaBrowserStateChange*Param` types. No member answers a native dialog, so each one the driver dismisses is reported as `BetaDialogDismissed(kind=..., message=...)`. An exception here stops the run, unlike an ordinary member error, so the method must catch its own failures.